Thinking that an exact match is tidier, a junior engineer named Yusuf moved his organization's subject prefix under `StringEquals`. Claude could no longer sign in to the role, and he is now tempted to loosen the value with a wildcard in place of the organization ID.

Neither works for a Claude Tag AWS role. `StringEquals` on the prefix never matches, so the prefix condition belongs under `StringLike`:

```json
"StringLike": {
  "identity.anthropic.com/agents:sub": "wimse://identity.anthropic.com/org/<your organization ID>/agent/*"
}
```

The wildcard may replace only the agent ID at the end, where an agent is Claude's identity in one Slack channel. Yusuf must never put a wildcard before `/agent/`. Every organization's tokens come from the same issuer with the same audience, which makes the `sub` condition the only thing in the trust policy that limits the role to his organization.